Drafting a variance narrative takes four inputs: the current actuals, the prior period, the budget and the chart of accounts. Claude Cowork gets them when all four sit together in a single folder on your machine and you point Cowork at that location. Cowork then reads the files from there and saves the narrative in the same place. This location is known as the working folder.